**Q: Apart from the bugs it fixed, what did Comcast say it gained from getting in early on Project Glasswing?**

Time and a peer community, according to Noopur Davis, Comcast's EVP, Chief Information Security and Product Privacy Officer. "Early access probably accelerated our understanding of the security capabilities of frontier AI models by about a year," Davis said in an Anthropic article dated October 6, 2026. Davis also said Comcast appreciates the community that Anthropic has built around the program, because it allows participants to share lessons learned and so helps the wider ecosystem. Project Glasswing is Anthropic's limited access program for defenders of critical infrastructure, through which Comcast used Claude Mythos Preview.